**We're scripting a drill: turn off the CMEK key, then confirm that Claude API calls fail. How long should the script wait before asserting?**

Allow for a full hour. Disabling a customer-managed encryption key (CMEK), or revoking Anthropic's access to it, can take up to 1 hour to apply, and requests in flight during that hour might still succeed. A check that runs right after the change could therefore see successes even though everything is working as designed. After that window, requests fail. Within about an hour of the key being disabled, Anthropic can no longer decrypt the data that the key protects. Plan for the cleanup as well: requests that fail while the key is disabled aren't retried when you re-enable it.